**Five requests in, and still too early to reconfigure thinking**

An agent on the Claude API has made four tool calls and is about to send the fourth result. Its developer wants a different `thinking` value for this fifth request, but should wait. Claude hasn't delivered its full response, and results sent in a user message merely carry the exchange forward. However many requests have passed, they form one assistant turn, and one turn uses one thinking setting. The parameter can be changed once that turn ends.